Traffic for a customer coming off zero data retention (ZDR) shouldn't reach a workspace with Enterprise Frontier Safeguards (EFS) on until Anthropic approves that customer's user profile. Getting to that approval on Claude Platform takes a short sequence, run after the account team has confirmed that the customer can be marked for EFS. The platform either pauses the customer's ZDR requests or switches them to 30-day retention, takes off the old mark, applies a fresh one, and looks at the resulting status. The cost of this remove-and-mark-again sequence is that the customer's ZDR ends.